New cache entries may show up after a switch from Claude Opus 4.8 to Claude Fable 5.2 even though nobody touched the caching code. The prompts behind them are those with at least 512 tokens but fewer than 1,024, which Claude Opus 4.8 considered too short. Claude Fable 5.2 halves the minimum cacheable prompt length for prompt caching, setting it at 512 tokens.